**I have an open MCP session in Go. How do its tools reach Claude?**

Loop over the session's tools, convert each one, and hand the collected slice to the Anthropic Go SDK's beta tool runner, which runs the tool use loop automatically. The converter is `mcp.NewBetaTool` from `github.com/anthropics/anthropic-sdk-go/v2/mcp`, which you install with `go get` first.

```go
var tools []anthropic.BetaTool
for mcpTool, err := range session.Tools(ctx, nil) {
    if err != nil { log.Fatal(err) }
    tool, err := mcp.NewBetaTool(mcpTool, session)
    if err != nil { log.Fatal(err) }
    tools = append(tools, tool)
}
runner := client.Beta.Messages.NewToolRunner(tools, anthropic.BetaToolRunnerParams{BetaMessageNewParams: params, MaxIterations: 5})
```

Here `session` is your connected MCP session, `client` is the Anthropic client, and `params` is an `anthropic.BetaMessageNewParams` holding the model, token limit and messages. Both the iteration and the conversion can return an error, so check each.